**The `MessageDisplay` hook event in Claude Code**

`MessageDisplay` is a hook event in Claude Code, Anthropic's agentic coding tool, and it was added in version 2.1.152. It concerns the text of assistant messages at the point where that text is displayed. Hooks that use the event can do two things with the text: transform it or hide it.